**Q: Can Terraform look up one of the credential stores that my Claude agents use, or do I have to keep those details somewhere else?**

Terraform can look it up. The Anthropic Terraform provider, which manages an Anthropic organization and its Claude Managed Agents resources as code, offers a data source named `anthropic_beta_vault`. It retrieves a vault, which is a store of credentials for use by agents during sessions.

`terraform init` installs the provider from the Terraform Registry for any configuration that uses `source = "anthropics/anthropic"`, the only official source address. A provider runs with access to your Anthropic credentials, and one installed from any other address could read them. The provider is in public beta, so breaking changes may require updates to your configuration.